**Q: New to Claude Code in VS Code. When an edit or a slash command fails, will it tell me why, or do I have to guess?**

In the interface called the new look, it tells you. Claude Code 2.1.334 (December 1, 2026) improved how failures show there: failed slash commands, edits, reads and MCP calls, blocked tool calls and crashes began saying plainly what went wrong. Steps that never ran began saying so, which lets you tell them apart from steps that ran and failed.

The same release improved permission cards for commands in the new look. Many of them began saying why a command couldn't be checked or why it needed care. That covered many cards, not all, so some may carry no such explanation.